**Q: To give a Claude Enterprise member a $500 spend limit, I send `"amount": 500`, correct?**

That has both the wrong type and the wrong unit. In the Claude API's beta Set Spend Limit method (`POST /v1/organizations/spend_limits`), a limit `amount` is a string holding a non-negative integer in decimal form, expressed in the minor unit of your organization's billing currency. For USD the minor unit is cents, so $500.00 is written `"50000"`, while `"500"` would mean only $5.00. Because the value is an integer, a fractional string such as `"500.00"` doesn't fit the format either.

```json
{
  "amount": "50000",
  "scope": {
    "type": "user",
    "user_id": "user_01WxYzAbCdEfGhJkMnPqRsTu"
  },
  "period": "monthly"
}
```